**Q: What does a review pass cost in a Managed Agents workflow run, and when would you skip it?**

A second look, where another agent reviews every item of a dynamic workflow run in Claude Managed Agents (beta), adds about one more agent per item, and every agent uses tokens. Leave it out when the job should be cheap or fast.

Size matters too. A run has a limit of 1,000, so when a job with reviews could go over it, tell the agent in its system prompt to have each agent take several items.

The review applies only to a run's items. It doesn't justify extra checkers for an agent that answers one question at a time, such as a support agent. That agent works out each answer itself and can be told to check its own work before replying.